`testdino-audit` is a skill in the TestDino plugin, published in the anthropics/claude-plugins-community GitHub repository. Its description limits it to one situation: the user has explicitly asked for a TestDino audit, and the target is Playwright automated test code. When both conditions hold, the skill routes the audit through the audit tools exposed by the TestDino MCP server, which connects AI coding agents to TestDino test data. Those tools are `get_audit_report` and `submit_audit_report`, or the legacy `test_audit`.